**Migrating a URL image mid-conversation is too late**

A developer notices that a document linked by URL in turn one is still being discussed many turns later, and wants to make it stable by inlining it. On the Claude API, that repair counts as an edit for preserved thinking: the earlier block no longer has its `url` source, so the history has changed. Content expected to be referenced across turns should therefore start out, in the opening request that carries it, as base64 or as a `file_id`.